# The Claude Agent SDK and its former name

The library now called the Claude Agent SDK was previously the Claude Code SDK. The new name reflects the SDK's broader capabilities: it is meant for building AI agents in general, including agents whose work goes beyond coding tasks. Older projects may still carry the earlier name in their dependencies and imports, so it helps to know how the two sets of identifiers correspond.

| Where the name appears | Claude Code SDK | Claude Agent SDK |
| :- | :- | :- |
| TypeScript/JavaScript package | `@anthropic-ai/claude-code` | `@anthropic-ai/claude-agent-sdk` |
| Python package, as installed with pip | `claude-code-sdk` | `claude-agent-sdk` |
| Python module, as imported | `claude_code_sdk` | `claude_agent_sdk` |

Python has two spellings to track. The package name uses hyphens and appears in install commands and dependency files, while the module name uses underscores and appears in `import` statements. Both changed with the rename. In TypeScript and JavaScript, one string serves for installing and for importing, and the `@anthropic-ai/` scope stays the same.

The documentation was reorganized along with the rename. It remains inside the Claude Code docs, where the SDK now has a dedicated Agent SDK section.

Swapping names does not finish a migration. Version 0.1.0 of the Claude Agent SDK introduced breaking changes for people coming from the Claude Code SDK, meaning changes that can require edits to existing code. Their purpose was better isolation and more explicit configuration. A project that moves to the new package therefore needs a review of those changes in addition to its new install command and imports.